To see which keyboard shortcuts a doc in Claude Docs supports on a German, Italian, or Nordic layout, or any keyboard that produces / with Shift+7, leave the text with Escape and then hit ?. The usual key combination triggers a numbered list on those layouts. The ? key by itself brings up the list whenever focus is outside a text box. On other keyboards, with focus inside the doc, even mid-typing or with view-only access, the combination to use is Cmd+/ (Ctrl+/ on Windows).